**Error codes in Anthropic TypeScript SDK 1.15.0**

Version 1.15.0 of the Anthropic TypeScript SDK, dated 2026-11-30, was made up of new error codes. `api_key_requester_unconfirmed` was added to the Admin API, and `user_profile_cleared` was added to workspace updates. The third change was a group of error codes covering the size limits of cost reports.